**I maintain a gateway in front of the Claude API. What must pass through for preserved thinking to work for my users?**

Forward the caller's `anthropic-beta` values and `thinking.block_binding` unchanged, and return `input_transformations` from the response. The API checks that the conversation before each replayed thinking block is unchanged, and anything your gateway rewrites is an edit that users can neither see nor fix.

Check your validation layer as well. An options schema that rejects unknown keys prevents a caller from setting `prefix_mismatch_behavior` to `"drop_block"`, the mode that drops invalid thinking so the request succeeds. The same guidance holds for libraries and proxies.